The issuer address of a brewery's batch-notes app cluster is `https://kubernetes.default.svc.cluster.local`, which cannot be reached from the public internet. The developer still wants pods to call the Claude API with the tokens the cluster signs.

Workload Identity Federation (WIF) handles such clusters with the `inline` JWKS source: the cluster's keys are pasted into the federation issuer. Fetch them from inside the cluster:

```bash
kubectl get --raw /openid/v1/jwks
```

The output is wrapped as `{"keys": [...]}`. Supply only the contents of the `keys` array, leaving that wrapper out:

```json
{
  "name": "onprem-k8s",
  "issuer_url": "https://kubernetes.default.svc.cluster.local",
  "jwks": {
    "type": "inline",
    "keys": [{ "kty": "RSA", "kid": "...", "n": "...", "e": "AQAB" }]
  }
}
```

These values work in the Claude Console wizard or the Admin API. When the cluster rotates its service account signing key, the developer must update the issuer, or token exchanges fail with a signature error.